**Q: I mounted a writable S3 folder for deliverables in my Bedrock Managed Agents session and assumed that marks it as the place for results. Do I need to do anything else?**

Yes. Mounting a folder as writable doesn't mark it for output. On an `s3_mount` resource in the beta Claude Managed Agents Create Session request on Amazon Bedrock, set `is_output` to true, and the model is told to put finished work in that folder. The field defaults to false, and sending null also selects false. It needs `mount_as` to be `read_write`.

```json
{
  "type": "s3_mount",
  "mount_as": "read_write",
  "mount_path": "/mnt/deliverables",
  "region": "us-east-1",
  "s3_uri": "s3://example-bucket/deliverables/",
  "is_output": true
}
```